The Vapi MCP connector lets Claude create and update assistants in a user's account on Vapi, a platform for voice AI agents that handle phone calls. Its Claude marketplace listing describes this work as building agents. The parts of an assistant that Claude can work on include its prompts, voices, models and first messages. Among the connector's assistant tools are `create_assistant`, `get_assistant` and `list_assistants`.